Priya, a developer at a market analysis firm, wants her agent to look things up online and read web pages. She edits the tool list of an existing session on Amazon Bedrock, adds entries for searching and fetching, and the request comes back with a 400 error.

The error is expected. For Claude Managed Agents on Amazon Bedrock (beta), the `web_fetch` and `web_search` tools are not supported. When she calls Update Session (`POST /anthropic/v1/sessions/{session_id}`) with a replacement `agent.tools` array, any entry in a tool's `configs` list that names either one fails with a 400 error.

To get the update through, Priya removes every `configs` entry that mentions `web_fetch` or `web_search` and resends. Since `agent.tools` is a full replacement, the array must still contain all the other tools she wants to keep, and the session must not be running at the time.